An endpoint administrator at a retail chain splits Claude Desktop's settings between two places: a small MDM (device management) profile and a bootstrap server that returns configuration to the app. She adjusts update and restart timing on the server, and the devices behave as if she had changed nothing.

The content of her MDM profile matters here. When the profile contains only app-behavior keys, Claude Desktop ignores user or server values that could undo these keys:

- `releaseChannel`, the choice between `stable` and `staggered` updates
- `relaunchEnforcementHours`, the hours users can keep working after a configuration change that needs a restart
- `configRecheckIntervalMinutes`, the minutes between checks for a changed managed configuration

The fix is to set any such values she uses in MDM itself, so that they no longer depend on the server's response or on what a user has set.